To be able to check what Claude says about a privacy policy, a user needs quotes that can be traced. Asking for a short answer per question, each with the specific policy language cited, provides them. Checking then means locating each quoted passage in the policy and reading the entire surrounding section, not only the quoted words. Claude Academy teaches this method in the lesson "Read your AI tool's privacy policy" of AI Fluency for Scientists (beta).